While writing a setup guide for her company's Mac meeting client, a technical writer reaches the passcode field and isn't sure whether to call it mandatory. The Zoom plugin in Anthropic's knowledge-work-plugins repository settles the wording in its macOS Meeting SDK reference. The meeting passcode goes in `ZOOM_MEETING_PASSWORD`, and the reference marks that variable "Conditional". That differs from `ZOOM_SDK_KEY`, `ZOOM_SDK_SECRET` and `ZOOM_ROLE`, which are marked "Yes" for required, so her guide shouldn't list the passcode as always needed.

For readers who do have to supply it, she can point to the two places the reference names: the Zoom invite details, or the Meetings API. Her guide entry reads: `ZOOM_MEETING_PASSWORD`, meeting passcode, conditional, found in the invite details or through the Meetings API.